**Q: Version and beta headers on the telemetry destination delete call: required or not?**

Both are optional. The Claude API's Delete a Telemetry Destination endpoint, `DELETE /v1/organizations/telemetry_destinations/{destination_id}`, is a beta organization endpoint that accepts these two headers:

- `anthropic-version`, an optional string, for example `2026-10-21`
- `anthropic-beta`, an optional array of `AnthropicBeta` values

Authentication is sent in addition to these. A request to `api.anthropic.com` that sets the version and omits `anthropic-beta` looks like this:

```bash
curl https://api.anthropic.com/v1/organizations/telemetry_destinations/$DESTINATION_ID \
    -X DELETE \
    -H 'anthropic-version: 2026-10-21' \
    -H "Authorization: Bearer $ANTHROPIC_API_KEY"
```

Running it deletes the destination for good.